The Claude Files API, which stores uploaded files for reference by `file_id`, has stable status. It is stable on four platforms: the Claude API, Claude Platform on AWS, Claude Models on Google Cloud (Anthropic managed), and Microsoft Foundry (hosted on Anthropic). The status is the same on each of them.